Who must sign off on a pull request is decided by the team itself under Anthropic's Claude Ship, through a policy kept as a file in the repo. That file settles three questions: which changes require a person, how many are required, and whether an approval from Claude counts. Riskier changes can be held for named people, while routine ones can be approved by Claude if the policy permits. The agent applying the policy is Claude Approvals, in beta.